**Returning arrays or primitives without stranding old MCP clients**

To stay interoperable with older Model Context Protocol (MCP) clients, a server whose tool returns a bare array, string, number, boolean or null as `structuredContent` has to send the same value a second time as serialized JSON text. Clients that only understand object-typed `structuredContent` can read that copy instead.

```json
{
  "content": [{ "type": "text", "text": "42" }],
  "structuredContent": 42
}
```

The second copy travels in a `TextContent` block, and SEP-2106 (created 2026-01-06, Final status) states the rule as a MUST.